While learning to package Claude Code plugins, a bootcamp instructor builds a practice catalog in a folder on her laptop and names it `claude-community`, thinking it sounds friendly. Registering it with `claude plugin marketplace add` fails with a line that starts `Failed to add marketplace:`.

The name is the obstacle. A marketplace is a catalog Claude Code installs plugins from, and `claude-community` is reserved for official Anthropic marketplaces. The `add` command refuses a reserved name unless the source is an `anthropics` GitHub repository, and it prints the reserved-name sentence after the `Failed to add marketplace:` prefix.

That sentence varies with the source. One form says `Only repositories from 'github.com/anthropics/' can use this name.` For a source other than GitHub or Git, such as her local directory, it ends with `can only be used with GitHub sources from the 'anthropics' organization`. Her practice marketplace needs a name that isn't reserved.